Before his team relies on a set of written instructions, a release engineer at a fitness-class startup asks which build of the vendor's kit those instructions were tested against. The team is adding Zoom meetings to an Android app, and he wants to compare the version on their machines with the one behind the advice.

The instructions are the Meeting SDK Android Guide, part of the partner-built Zoom plugin for Claude in the GitHub repository anthropics/knowledge-work-plugins. The guide's validation snapshot, its record of what it was checked against, names one local package: `zoom-sdk-android-6.7.5.37500`. According to the guide, that package contains `mobilertc.aar`, sample apps and dynamic sample modules.

The engineer can set the name of his team's SDK (software development kit) package beside `zoom-sdk-android-6.7.5.37500` and see whether the two match.